Priya monitors cloud activity for a game studio that runs on Google Cloud. The studio is thinking about giving Anthropic the use of a studio-owned key to encrypt its Claude data, and Priya has started sketching a spreadsheet for tracking when an outside party uses that key.

Her cloud provider already keeps that record. With a customer-managed encryption key (CMEK), every operation that Anthropic performs with the key is recorded in the audit logs of the organization's own cloud provider. If the studio provisions its key in Google Cloud KMS, Priya looks in Google Cloud's audit logs to see Anthropic's key operations. An organization using AWS KMS or Azure Key Vault finds the record with that provider instead. CMEK, which encrypts certain data in Claude such as chats, projects, and files, is available to eligible organizations on Enterprise plans and the Claude Platform.